A developer who belongs only to a claude.ai organization can't register an app for signing in with Claude (beta) there. Registration happens in a Claude Console organization that is on `api.anthropic.com`, the first-party Claude API. If the product runs its own server, the developer also plans how that server will prove the app's identity: with a Console-created client secret, or with a JWT signed by an identity provider (AWS, Google Cloud, and Kubernetes are examples). The permission needed in the organization is the Admin role.